**Our team lives in spreadsheets. Am I correct that the Lumonic plugin for Claude has dedicated tools for both tables and Excel?**

Yes, it has two of each. The Lumonic plugin, which brings portfolio monitoring and reporting data into Claude, provides the table-view tools `views_table_query_guide` and `views_render_table`. Its Excel tools are `excel_functions_list` and `excel_formulas_validate`. Lumonic's listing in the Claude marketplace counts building portfolio tables and generating refreshable Excel formulas among the things the plugin can be used for. The table tools begin with `views_` and the spreadsheet tools begin with `excel_`. In both cases Claude works only with the Lumonic workspaces and data available to the authenticated user.